**Runbook: tidying up after a Managed Agents experiment (Python SDK)**

Use these steps when an experiment with Claude Managed Agents and memory stores (beta) is finished. A memory store is persistent storage that an agent carries across sessions; a session is one run of the agent, with its own transcript.

1. List the stores in the workspace, archived ones included, since they are left out by default:

```python
for memory_store in client.beta.memory_stores.list(include_archived=True):
    print(memory_store.id, memory_store.name, memory_store.archived_at)
```

2. Decide between archiving and deleting each store. Archiving makes it read-only, blocks attachment to new sessions, and cannot be undone:

```python
client.beta.memory_stores.archive(store.id)
```

Calling `client.beta.memory_stores.delete()` instead removes the store permanently, along with all of its memories and versions.

3. Deal with the sessions as a separate task. Sessions are stateful resources, and their transcripts persist until you delete them. Ending the experiment does not count as deleting them.

4. Record the data handling status in the experiment write-up, so that whoever builds on the work knows it. Memory stores are not eligible for zero data retention (ZDR); the one exception is self-hosted Managed Agents under Legacy ZDR. They are also not eligible for HIPAA, a status that covers every Managed Agents sub-feature and has no listed exception.

5. Name the endpoints that these terms apply to: `/v1/agents`, `/v1/sessions` and `/v1/environments`. All three are outside HIPAA eligibility, and outside ZDR eligibility apart from the Legacy ZDR case in step 4.